Some matters depart from a practice's usual playbook, for example through a different liability cap or a relationship-preserving tone toward a counterparty who is a strategic partner. Anthropic's privacy-legal plugin (claude-for-legal repository) captures such overrides when a matter is opened, along with the client, one or more counterparties, the matter type, the confidentiality level, the slugs of connected matters and 2–5 sentences of key facts on the subject, stakeholders and stakes. These questions form the intake interview of the matter-workspace skill's `new <slug>` subcommand.